Bling MCP, the Model Context Protocol (MCP) connector that links a Bling ERP account to Claude, lists several tools whose names concern products. In the plugin's Claude marketplace listing, they include one that begins with `get` and four that begin with `create`:

```
createProduct
getProduct
createProductCategory
createProductGroup
createProductSupplier
```